`rewindFiles()`, the Claude Agent SDK method that restores files to a checkpoint (`rewind_files()` in Python), has a limit around shell commands. It doesn't undo what `sed -i` or another Bash command did to a file. The exception is a file that a tool such as Write or Edit had modified in the main conversation. For any other file, changes made through Bash remain on disk after the rewind.